**Q: What does Parcha do, and who uses it?**

Parcha offers AI agents that help fintechs and banks carry out financial crime compliance. It is listed under Business intelligence in "Powered by Claude", Anthropic's curated directory of businesses that use Claude. Parcha's listing names Airwallex, Pipe, Flutterwave and IG as companies that use its agents. It gives three uses: carrying out business due diligence, reducing false positives in AML (anti-money laundering) screening, and verifying documentary evidence in real time. The customer names and uses are Parcha's own description in the listing.